Opening a matter, seeing all matters, changing the active one, archiving one and stepping back to practice-level work are the five jobs that a multi-client practitioner can do with workspaces in Anthropic's privacy-legal plugin (claude-for-legal repository). In that order they map to `new <slug>`, which includes a short intake, `list`, which reports status and the active flag, `switch <slug>`, `close <slug>` and `none`. A slug is the matter's identifier. All five are subcommands of the matter-workspace skill, whose argument hint summarizes them:

```
argument-hint: "<new | list | switch | close | none> [slug]"
```